**The `/model` picker in Claude Code 2.1.319**

The `/model` picker in Claude Code, Anthropic's agentic coding tool, changed its layout in version 2.1.319. Older models were grouped under a row labeled "More models". Before that release, the picker listed the older models after the current ones.